**Nothing to browse on a fresh setup**

Sam, a computer science student, has just started using Claude Code and wants to browse ready-made add-ons. The list he opens is empty, and he wonders whether his installation is broken.

Those add-ons are plugins, and Claude Code installs them from catalogs called marketplaces. An empty **Discover** tab in `/plugin`, with the message `No plugins yet`, means no marketplace is registered, so there's no catalog to show. The same cause makes `claude plugin marketplace list` print `No marketplaces configured` in the shell.

Sam adds the official marketplace, `anthropics/claude-plugins-official`. He types this at the Claude Code prompt inside a session, since `/plugin` doesn't run at a shell prompt:

```text
/plugin marketplace add anthropics/claude-plugins-official
```

When the add works, **Discover** lists that marketplace's plugins.